Naming the wanted tool in the prompt is how a developer steers Claude Sonnet 5.5, Claude Mythos 5.2 and the other models that reject forced tool use (`tool_choice` types `any` and `tool`). An instruction such as "Use the get_weather tool to answer" sets the expectation, and a retry covers responses that contain no call. For arguments that match the tool's schema, the tool definition carries `strict: true`; that holds when the response's `stop_reason` is `tool_use`. The Claude API `tool_choice` value to send with this pattern is:

```json
{"type": "auto"}
```